The build-connector skill of Anthropic's Small Business plugin says that recommending a manual export over a fragile screen-level automation, one that relies on a vendor's interface, is usually the right call, and that owners respect being told. After warning that the automation is "held together with tape," Claude's sample wording continues:

```
Before we go there: can you export this manually once a week? Less clever,
but it'll still work next year.
```